Monday brings the same back-office chores for the office manager of a travel agency: checking who leaves this week, getting their papers ready, seeing how the business is doing, filing client correspondence and bringing the books up to date. She wants to know if any of that can be done by asking Claude.

The Claude marketplace listing for the itinovo CRM plugin names these tasks. The plugin works on itinovo, a CRM for travel agencies, tour operators and DMCs. According to the listing, users can review the week's departures and prepare their documents, review the agency's numbers, record a client's emails on the booking, and enter a period's invoices and payments into the accounting software.

These come in addition to sales tasks such as drafting quotes, so her operational and bookkeeping chores are handled through the same plugin, by talking to Claude.